**Q: What missing prerequisites trigger an error in Step 4 of the clinical-trial-protocol skill?**

Step 4 of this skill, part of Anthropic's healthcare plugin, defines two prerequisite errors for Claude to show. The first applies when Step 3 is not completed, and it displays the current `step_3_status`, a field in `waypoints/02_protocol_metadata.json`. Its opening lines are:

```
Error: Step 3 must be completed first.
Current status: step_3_status = [status]
```

The second applies when required protocol section files are missing. That message begins "Error: Required protocol section files not found." and lists the expected files, `waypoints/02_protocol_foundation.md` (Phase 2 output) and `waypoints/03_protocol_intervention.md` (Phase 3 output), asking that Phases 2 and 3 be completed first.